A tester is drafting boundary cases for a form that creates work tickets, and she needs the allowed categories, the title limit and the estimate range. Her team is building from the Canopy plan, `prompts/canopy/BUILD_PLAN.md`, in Anthropic's archived anthropics/riv2025-long-horizon-coding-agent-demo repository, which describes a JIRA-like project manager.

The plan calls a ticket an issue. Its `type` is one of Story, Bug, Task, Epic or Sub-task, and its `priority` is one of Highest, High, Medium, Low or Lowest. The title field, `summary`, is required and holds at most 255 characters, so an empty title and a 256-character title both break the specification. The estimate, `storyPoints`, is optional and runs from 0.5 to 100. The `key`, such as "CAN-123", is generated. The `status` is a string that references a board column, for example "todo", "in-progress" or "done".